**Q: What exactly does the Remove button under Import history wipe in Claude Desktop on 3P? Can I reverse it?**

You can't reverse it. **Remove**, in **Settings > Import & export**, deletes every session that the import brought, along with anything you added to those sessions since. It also deletes the projects that the import made, and the designs and slide decks that it brought, including your changes to them.

Two things survive from those projects. Their folders stay on the computer, and sessions that you started in them stay in the app. In Claude Desktop 20.24353.0 or later, a project in which you started a session is kept too. If you plan to reimport, make sure the new export covers every session you want back.